Project grouping, project tag grouping, or the two combined: a Usage and Cost Analytics API report (beta, Claude Enterprise only) supports each. A project tag is a label like `cost_code` on a claude.ai project, and `null` means no project or no tag value. A month grouped by both, with names in place of IDs:

| Project | `cost_code` | Cost (USD) |
| --- | --- | --- |
| Market analysis | `CC-4410` | $864 |
| `null` | `null` | $500 |
| Contract review | `CC-4410` | $300 |
| Office move | `null` | $150 |

With `cost_code` as the sole grouping, `CC-4410` shows $1,164 and `null` shows $650.